Whether a Zoom Contact Center app requires backend identity mapping decides how many skills its build calls for. If the mapping is required, `zoom-oauth` joins the list; `contact-center` and `zoom-apps-sdk` are needed either way. This list comes from the partner-built Zoom plugin for Claude, in its use case on surviving engagement switches, titled Contact Center App Lifecycle and Context Switching.